**Seeing or rotating a tunnel token from Go**

Revealing a tunnel's token on the Anthropic API is a POST request, not a GET, and so is rotating it. The paths are /v1/tunnels/{tunnel_id}/reveal_token and /v1/tunnels/{tunnel_id}/rotate_token, and anthropic-sdk-go returns the result of either as `*anthropic.BetaTunnelToken`. In Go code, the first is `client.Beta.Tunnels.RevealToken` and the second is `client.Beta.Tunnels.RotateToken`, both in the beta namespace.

```go
client.Beta.Tunnels.RevealToken(ctx context.Context, tunnelID string, body anthropic.BetaTunnelRevealTokenParams) (*anthropic.BetaTunnelToken, error)
client.Beta.Tunnels.RotateToken(ctx context.Context, tunnelID string, params anthropic.BetaTunnelRotateTokenParams) (*anthropic.BetaTunnelToken, error)
```